**Writing the failure message that Claude reads from a tool**

To tell Claude which request went wrong or suggest an alternative, a custom tool handler in the Claude Agent SDK catches the failure and returns text of its own. The result also needs a marker, so that it counts as a failed call and isn't taken for strange-looking data. The spelling of that marker depends on the language: a Python `@tool` handler adds `"is_error": True` to the returned dict, and a TypeScript `tool()` handler adds `isError: true`.

```typescript
return {
  content: [{ type: "text", text: `API error: ${response.status} ${response.statusText}` }],
  isError: true
};
```